An animated explainer assembled from text, charts, shapes, and images can be produced without calling a video generation model, by having Claude write code that animates those elements. That code-based approach is how Claude Motion works, a feature Anthropic made available in beta on October 8, 2026, and listed under Artifacts in the Claude changelog.